**Admin note: artifact template defaults on Claude Team and Enterprise plans**

Artifacts are the designs, decks, documents, dashboards, and tools that Claude builds beside a conversation, and templates are starting points for them. Owners should know one prerequisite and several defaults.

**Prerequisite.** Artifacts need Cloud code execution and file creation, labeled Create and edit files in the updated Settings layout. Team and Enterprise organizations turn it on in Organization settings > Capabilities. Users on Free, Pro, Max, and Ultra find it in Settings > Capabilities.

**Docs, Slides, and Design.** All plans include these three, on by default. Enterprise is the exception on timing: the default switches on October 15, 2026, and owners can enable them earlier.

**Data.** Offered on Pro, Max, Ultra, Team, and Enterprise, this template draws on data platforms or connected apps like Salesforce to build dashboards, data stories, narrated short videos, and letters. Claude writes the queries, and each chart shows the query behind it and when it was last refreshed. For Enterprise, the default-on date is November 20, 2026, unless an owner has saved a setting already.

**Sheets and Whiteboards (beta).** Sheets makes spreadsheets with formulas across tabs, and the user and Claude edit the same cells. Whiteboards is a shared board where a team and Claude think through ideas. Both betas cover Pro, Max, Ultra, Team, and Enterprise. Team organizations have them on by default, while Enterprise organizations have them off until an owner turns them on.

**Motion (beta).** Only Team and Enterprise plans offer Motion, which produces animated explainers, charts, and walkthroughs from a user's content and exports them as MP4 video. A request to adjust one detail, like a number or the timing, leaves everything else unchanged. Motion follows the same defaults as the other betas: on for Team, off for Enterprise until an owner enables it.